**How is depreciation on worn parts worked out in the desk_agent eval?**

Step 9.4 of the fictional Acme Insurance manual, in the desk_agent eval of Anthropic's claude-cookbooks, depreciates parts that have a wear category in the Appendix A catalogue, using the manual's 3.3 schedule. Part age is the number of whole years from the part's last replacement per the service history, or from the vehicle's first in-service date if it was never replaced, to the date of loss. The depreciation percent is the yearly rate times the age minus the years stated after "after year", if any. It never falls below 0% or rises above the stated maximum, and it reduces the payable part price only, not the labor.